An IT administrator, Marcus, is drawing up an inventory of the AI software his colleagues use to reach outside data. He has listed Claude Code, Claude Desktop and Visual Studio Code, but he doesn't know which role these applications play in the connections.

In the Model Context Protocol (MCP), each of the three is an example of an MCP host. The host is the AI application that coordinates and manages one or multiple MCP clients. A client is the component that maintains a connection to an MCP server, and a server is the program that provides context. Marcus should therefore record Claude Code, Claude Desktop and Visual Studio Code as hosts, and list the programs they connect to, such as the filesystem server or the Sentry MCP server, separately as servers.